**How to prepare material for ZSky jobs**

The ZSky plugin from the Claude marketplace works on files the user provides, and its listing says all of that work runs on the user's machine. Since the plugin starts from existing files, preparation mostly means gathering the right inputs for the job at hand.

1. **For an ad set,** collect one image, the ad copy and the logo. ZSky's listing describes exporting that single image as a matched ad set in every placement size, carrying the user's copy and logo.

2. **For a product image,** have a cutout of the product ready. The listing says the plugin places the user's product cutout on a backdrop.

3. **For utility work,** bring the files that need handling. ZSky's listing names exact sizes, file conversion and contact sheets among its tasks.

4. **For repeated branding,** the listing mentions a reusable brand kit.

In the ad set and the product image, the image, copy, logo or cutout belongs to the user and is supplied as a file. The listing presents the output as a finished version of that material, produced locally.